**Beginner here. My Claude Managed Agents agent should first find all the Python files in a project, then find the lines that say TODO. Is that one tool or two?**

Two, and both come with `agent_toolset_20260401`, the prebuilt toolset in Claude Managed Agents.

Finding the Python files is file pattern matching, which `glob` does quickly using glob patterns (wildcard patterns such as `*.py`). Finding the TODO lines is text search, which `grep` does using regex patterns, short for regular expressions.

A quick way to keep them apart: `glob` matches files against a glob pattern, and `grep` searches text against a regex pattern. Keep both enabled for this task, since each covers one of the steps.